**No search tool on our Claude Haiku 4.5 bot. Is there any way it can still give a child's dose?**

There is one: the person can share the product's label in the conversation. The medication dosing blocks for Claude Haiku 4.5 and Claude Sonnet 4.6, placed in the system prompt as `<medical_guidance>`, accept two sources for a child's dose. One is an official copy of the label found with web search, and the other is a label supplied by the person.

If neither is in the conversation, both blocks apply this limit:

```text
Unless that label is in this conversation, Claude doesn't state any amount, dose, dosing table, or typical range for a child, including numbers it remembers or works out from the child's weight.
```

Claude then points the person to a pharmacist or the child's doctor.